**What does /incident-response actually do in Cowork?**

`/incident-response` is a skill that ships with the Engineering plugin for Claude Cowork. It runs an incident response workflow with three parts: triage, communicate, and write the postmortem. The skill is already structured to walk through an incident channel and reconstruct a timeline, so you don't have to design that process yourself.

Treat it as a starting point. You can edit it with your own feedback so that it carries your team's postmortem template, severity definitions, and rules for blameless language, meaning wording that describes what the system did and not who made a mistake. It sits alongside other incident-and-ops skills in the same plugin.